A private key meant for the OAuth 2.0 JSON Web Token (JWT) bearer flow goes into a Claude Tag Bundle as type `oauth2_jwt_bearer`. If what you hold is a Google Cloud service account's key file, pick `gcp_service_account_key`. A username paired with a password maps to `basic`, while an API key or token that travels in an HTTP header maps to `bearer`. Those four are what Claude Enterprise organizations can add with the beta Claude Tag API.